**`accountId` in Jira Cloud**

`accountId` is the identifier that the Jira Cloud REST API uses for users everywhere. The `jira-api` skill, part of the Jira plugin in Anthropic's anthropics/claude-tag-plugins repository, pairs this with a warning about email: Jira Cloud hides a user's email address unless that user has made it public. Code should therefore not rely on the `emailAddress` field being present in a response.